A gym franchise with separate accounts for each location asks its class-booking vendor, "What do we enter so our agents can use your MCP server?" The vendor's developer has no settings page or instructions to point to yet.

The franchise's agents run on Claude Managed Agents and authenticate with workload authorization grants (beta, by request), short-lived JWTs exchanged for access tokens at the vendor's authorization server. Besides storing the customer's issuer URL, the vendor owes each customer three things at onboarding:

* **Scopes:** a statement of which scopes to request.
* **Account identifiers:** because this customer can have several accounts, an identifier for each one, such as `acme-prod`, which the customer sets as `aud_tenant`.
* **Policy controls:** a way to decide what agents may do, either through one policy for all of the customer's agents or narrowed by workspace or agent ID.